Members of an astronomy club share an observation-planning assistant, and the backend funnels all their chats through one worker that looks up history by telescope name. Two people planning nights on the same instrument end up with interleaved records.

For Claude Sonnet 5.5, this matters beyond muddled answers. Preserved thinking on the Claude API means each `thinking` block's `signature` records the specific conversation that produced it: the system prompt, the tools and every earlier message. A block replayed under a different conversation does not match that record, so the reasoning is lost (`drop_block`) or the request fails (`error`).

Session handling is therefore part of the mandatory code review. The developer should trace how histories are keyed and ask whether shared session keys or multiplexed users can carry a thinking block from one conversation into another.